Programmatic Tool Calling (PTC) in the Claude API is a good choice when sequential dependencies exist, that is, when one tool call depends on the results of previous calls. An expense analysis illustrates the pattern: custom budgets are checked only for the employees who exceeded the standard limit, so the budget lookups cannot begin until the expenses have been analyzed. With PTC, Claude writes code in the code execution environment that makes the earlier calls, evaluates their results and then issues the dependent calls.